One constant at the top of a Python test script names the model for a Claude-powered poetry workshop tool, and the script stamps that constant onto every saved result. The app itself reads its model from a different settings file, which the developer forgot to update.

For evals in the `/claude-api build-eval` layout, the `model` field on each `results.jsonl` row, the per-case record of scores and metrics, is copied from the API response. The runner's config is the wrong place to take it from, because config only shows what someone intended to call.

The row's `cost_usd` is derived from its `model` and `usage`, so a value read from the response keeps a swapped model from being priced at a stale rate. It also exposes this developer's mistake: the rows would still show the old model, making the failed swap visible.